A quality assurance tester named Kenji had grown tired of demos that stop once the first screen appears. He wanted to see a project carried through every stage of making software, with more than one job represented, and he wanted to try the result himself.

The description of "Building with Claude on Google Cloud," a session at Code w/ Claude 2026, speaks to both wishes. In the presenters' words, "We'll build a feedback app spanning five roles and the full software lifecycle." The project is therefore a feedback app, and its scope is five roles and the whole lifecycle rather than a single step. For Kenji's second wish, the description adds: "You can test the finished app at the end of the session." To try the app himself, he would need to stay until the session closes.